During signup for a grant-writing assistant, a nonprofit approves the app, the server's follow-up call times out, and the automatic retry comes back with `invalid_grant`. The developer can't tell whether to call it a success or a failure.

Linked billing, a Claude Platform OAuth beta feature, settles this by link status. After a timed-out code exchange whose retry returns `invalid_grant`, the next step is to check whether the customer is linked. In the Claude Console, the User profiles page marks the profile **Linked** for Admin members, and the app's **Overview** tab lists connections under **Linked customers**.

If the nonprofit isn't linked, the developer starts again from the pushed authorization request, the earlier step that leads to the customer's approval, and exchanges the new code. If it is linked, recovery depends on the scopes requested.